The Risk Assessment and Assumption Analysis skill in Anthropic's Bio-Research plugin offers a rule of thumb: "If you have a risk level 5 assumption three years out, pick another project." Level 5 is the top of its 1-5 scale and marks an assumption held with under 10% confidence. Phase 5 of the skill, Risk Mitigation Strategies, then has Claude help develop mitigation strategies for each high-risk assumption, meaning any scored at level 4 or 5.